A bookstore chain's developer keeps a counter of nights on which an attestation was absent from the results, and is unsure which nights should move it.

The counter belongs to a row 10 placeholder in the daily Security posture check on the Claude Compliance API. That placeholder stands in for an Activity Feed activity missing from your store while the Security posture endpoint shows the attestation. It resolves when two runs in a row do not show the attestation. Two kinds of run leave the counter untouched, neither adding to it nor resetting it: a run that did not read the organization (a 404, or calls that failed after retries) and a run that shows `not_evaluated`.

So the sequence absent, `not_evaluated`, absent resolves the placeholder. Should the attestation show again afterward, reopen the same placeholder instead of creating another.